Someone on a sheet-music app's team carried over letterbox code from an earlier detector, which subtracts a margin from the top and left of every box. With Claude locating the staves, that step now pushes highlights out of place.

The subtraction should go. The Claude API may pad an image after resizing it, but padding goes only on the bottom and right edges and never discards content. The origin `(0, 0)` stays at the top-left corner, with x growing rightward and y downward. One linear rescale per axis maps a returned point back, as in this Python:

```python
orig_x = x / resized_w * original_width
orig_y = y / resized_h * original_height
```

Here `resized_w` and `resized_h` are the dimensions after resizing and before padding, computed with the limits of the called model's resolution tier. Padded dimensions must not be used as the divisor.